**Which streaming event matches HTTP 529 in the Claude API?**

A developer who handles HTTP status code 529 on non-streaming Claude API requests may want to know how that condition shows up once responses are streamed. The matching stream event is named `overloaded_error`. The Claude Cookbook's Retrieval Augmented Generation guide of July 2, 2024 recorded the pairing among its evaluation's expected answers, using the qualified wording that the event "would normally correspond to" 529 when the request is not streamed.